A Workspace created through the Claude API with no residency settings stores its data in the `us` region, permits every inference geo, and falls back to `global` when a request names no geo. The storage region cannot be changed afterward. The response from Create Workspace (`POST /v1/organizations/workspaces`) reports these defaults as follows:

```json
"data_residency": {"allowed_inference_geos": "unrestricted", "default_inference_geo": "global", "workspace_geo": "us"}
```

The parameter that was omitted, and the response field that lists the values, is `data_residency`.